Three forms are accepted when a request adds an entry to a multiagent roster in Claude Managed Agents on Amazon Bedrock (beta): an agent ID string, a versioned agent reference, or `self`. Once resolved, a roster entry always has a concrete version. It consists of `type: "agent"`, an `id` string and a `version` number in int32 format, and its type is `BetaManagedAgentsAgentReference`.

```
BetaManagedAgentsBedrockMultiagentRosterEntryParams =
  string or
  BetaManagedAgentsAgentParams or
  BetaManagedAgentsMultiagentSelfParams
```